**`CLAUDE_ASYNC_AGENT_STALL_TIMEOUT_MS`**

`CLAUDE_ASYNC_AGENT_STALL_TIMEOUT_MS` sets the stall watchdog for subagents in the TypeScript Agent SDK. Its default depends on the stream watchdog, which aborts requests whose response body stops streaming. With that watchdog on, the default equals `CLAUDE_STREAM_IDLE_TIMEOUT_MS` plus 5 minutes, or `600000` unless that variable is raised. With it off, the default is `600000`. Claude Code versions before v2.1.257 always defaulted to `600000`.

```typescript
import { query } from "@anthropic-ai/claude-agent-sdk";

const result = query({
  prompt: "Analyze this code",
  options: {
    env: { ...process.env, CLAUDE_ASYNC_AGENT_STALL_TIMEOUT_MS: "120000" },
  },
});
```